The report-builder skill in Anthropic's small-business plugin directs Claude to match a request to a saved report by intent, because owners rarely use a report's exact name. It lists four examples. "Run the weekly one" points to the only report with weekly cadence, and Claude asks which one if there are several. "Same as last time" points to the most recently run report. "The Monday numbers" points to the report whose cadence is Monday. "My sales report" points to the report whose primary metric is sales.